Keeping a brand consistent across many digital channels is hard when the only reference is a static guideline document written by an agency. One company that addresses this with Claude is brand.ai, which Anthropic lists as a small, North American customer in the professional services industry. Working on the Claude Platform, brand.ai converts fixed guidelines into what Anthropic's case study calls dynamic brand engines, AI-powered systems meant to hold a brand steady wherever it shows up.